When a list of accepted Enterprise Admin Console organizations has no effect on a managed machine, its location is worth checking. Claude Code disregards the list if it comes from the HKCU registry, from server-managed settings, or from the output of a `policyHelper`. It is also disregarded when the same source sets `forceLoginOrgUUID`. The correct home is the machine's MDM policy, or a managed settings file on a machine without one. These placement rules apply to `allowedAdminConsoleOrgUUIDs`, which needs Claude Code v2.1.336 or later.